# Code review: a cleanup script for failed `helm upgrade` runs after a restore

An operator of self-hosted Claude Managed Agents on Kubernetes proposed this Bash snippet for restores where the servers are ready but `helm upgrade` still fails:

```bash
kubectl -n <namespace> delete secret <name>
# then run the server's helm upgrade again
```

**The suspicion is reasonable.** After the servers start, a Job checks each environment's key against the database. If an environment key was created later than the backup, the restored database doesn't contain it, and the failing Job causes Helm to fail.

**Blocking: the script deletes without checking.** Deleting the Secret is correct for one log message only. Confirm the cause first. Open a second terminal and store the name of the server's Deployment:

```bash
server=$(kubectl -n cma-server get deployment -l anthropic.com/role=server -o jsonpath='{.items[*].metadata.name}')
echo "$server"
```

Empty output means that you should check which cluster `kubectl` points to. Start the server's `helm upgrade` again in the first terminal, and read the Job's log in the second while Helm is waiting:

```bash
kubectl -n cma-server logs job/$server-environment-<environment-name>
```

Look up `<environment-name>` under `environments` in the server values file.

**Requested change: branch on the log.**

- The line `Secret {namespace}/{name} records key {key}` identifies the Secret to delete, and it supplies the namespace and name for the `delete secret` command.
- A different error means that the Secret stays in place, and that error is the one to fix.

**The last step is fine.** One more run of the server's `helm upgrade` recreates a deleted Secret, and the recreated Secret holds a new environment key.